**Two teams share one workspace. Could the experimental team's sessions pull in the production team's vault?**

Yes. In Claude Managed Agents (beta), anyone able to start sessions in a workspace can reference the vaults in it. Workloads with different trust levels should therefore keep their vaults in separate workspaces.

Splitting them is half the job, since each workload must also be confined to its own workspace. Where you can, use a Workload Identity Federation rule enabled only in that workspace. It gives your application short-lived Claude API access tokens, which means no long-lived Claude API key exists to leak. Where federation isn't possible, use an API key scoped to that single workspace.